Links that use the `claude://` scheme are deep links handled by Claude Desktop, and an organization can turn that handling off through managed configuration. The control is a true-or-false value that first shipped in v1.6889.0, dated 2026-05-08. For plist or registry deployment through MDM (mobile device management), the key to set is `disableDeepLinkRegistration`.